Priyanka pointed her MCP server's event callbacks at her laptop's local address and nothing ever arrived. An MCP server only delivers Events webhooks to a public `https` address.

To use the receiver built into the MCP Inspector web client, she runs a tunnel to the UI port with either command:

```bash
ngrok http 127.0.0.1:6274
cloudflared tunnel --url http://127.0.0.1:6274
```

She then gives the Inspector the tunnel's URL with the `--webhook-public-address` flag, the `MCP_WEBHOOK_PUBLIC_ADDRESS` environment variable, or **Client Settings → Webhook receiver (Events)**. The Events tab itself needs a modern-era connection to a server that declares the Events extension.

The tunnel forwards the whole port. Priyanka must not add its hostname to `MCP_INSPECTOR_ALLOWED_HOSTS` or `ALLOWED_ORIGINS`, which would serve the page and its API token to anyone with the URL, and she must not use `--dev` behind it.